**Two places where a Claude app eval can drift from reality**

An eval for a Claude-powered application has three parts: input examples, a runner that sends each input through the app, and a grader that scores each output. The runner and the grader can each produce believable numbers that describe the wrong thing.

On the runner side, the first risk is substitution. A script that rebuilds the Claude call from scratch is a second implementation of the app. When it diverges from production, nothing announces the difference, and the scores measure the copy. The runner therefore has to call the application's actual entry point.

The second runner risk is faulty recording. A column that should never be zero, such as latency on a successful case, sometimes shows zero anyway. The usual causes are a field name that does not match, a lookup that failed without an error, or a default value that hid an exception. Such a zero is a runner bug, and the output stays unpresented until the bug is fixed.

On the grader side, the risk is an over-trusted model judge, meaning an LLM that scores outputs against a rubric. These judges are convenient and usually reasonable, yet they can be gamed and can fixate on surface features. A programmatic check is preferred wherever one exists, and graded examples should be shown to the eval's user before a rubric is locked in.

That review connects to the two sign-offs every eval needs: one on the inputs and one on the grading method. Forty plausible inputs and a sensible-looking rubric that the user never saw add up to an eval nobody trusts.